**We filter all traffic at an external gateway. Is `localhost` covered?**

It isn't. Rules enforced outside the container can't block loopback (`localhost`, `127.0.0.1`). This matters for the browser toolset (beta, in Anthropic's Python and TypeScript SDKs) even when you pass a URL policy, the function that vets each `navigate` URL. A link Claude clicks or a redirect bypasses that function and can take the browser to three kinds of destination: loopback, link-local addresses such as the cloud metadata address `169.254.169.254`, and private network ranges.

Egress rules on the container can block the link-local and private addresses. You should also intercept requests in your driver with the policy's rules, noting that a basic request hook doesn't see redirect hops.